**Is the spend data on a pending increase request a snapshot?**

*Q: I'm building a little review screen on top of the Claude API for spend limit increase requests that haven't been decided yet. I assumed the spending figures in the response are frozen at the moment the person asked. Right?*

That assumption is mistaken for undecided requests. When you call the Claude API's Get Spend Limit Increase Request endpoint, `GET /v1/organizations/spend_limit_increase_requests/{spend_limit_increase_request_id}`, on a request that is `pending`, the response carries a `spend_summary` that is live. The summary describes the requester, meaning the person who asked for the higher limit, and it is given at the request's period. The live behavior is tied to the `pending` state, so your review screen can rely on it while a request is still pending.